Priyanka published a short list of approved MCP servers for her university lab's Claude Code users. A week later she found that a student had added another entry to the list in his own settings file, and his unapproved server loaded.

Her `allowedMcpServers` list was a soft allowlist. While `allowManagedMcpServersOnly` is off, users can broaden the list from any settings file, `~/.claude/settings.json` included. To make her list authoritative, Priyanka sets both keys together in a managed settings source, such as server-managed settings or `managed-settings.json`:

```json
{
  "allowedMcpServers": [
    { "serverUrl": "https://search.example.com/mcp" }
  ],
  "allowManagedMcpServersOnly": true
}
```

This is the approved-catalog pattern, in which users add the listed servers they want and others are blocked. Some servers still skip the allowlist check, such as those provided through `managedMcpServers`.